**Q: How does Auto in Claude Enterprise decide what to use? And is the model the only thing it sets?**

It sets two things. With Auto, the model router that Anthropic released in beta for Claude Enterprise on December 14, 2026, Claude reads the first message of each new chat and chooses both the model and the effort level. The model is one of three: Claude Haiku 5.5, Sonnet 5.5 or Opus 5.5. At launch, the choice rested on the type of work in that first message, with Haiku 5.5 for simple tasks, Sonnet 5.5 for everyday work and Opus 5.5 for complex work.